**Q: Which exemptions does the compliance-check skill in Anthropic's Legal Productivity Plugin list for data subject requests, and when do I check them?**

A: Check them before fulfilling the request, the compliance-check skill says. It names five exemptions as common across regulations: defending or establishing legal claims; legal obligations requiring retention; public interest or official authority; freedom of expression and information, which it ties to erasure requests; and archiving in the public interest or scientific/historical research. In the skill's response process, any exemption applied must have its basis documented. These are the skill's summaries, which it says are not legal advice and should be reviewed by qualified legal professionals.